A first pass at replicating a paper now reaches quantitative researchers the same day they hand the paper over, where earlier the job was deferred until they had bandwidth for it. The same-day result is a first pass, and it comes from working with Claude Code, according to "The AI Investment Firm", a guide from Anthropic.